**How do I mark a Claude API message as belonging to a specific customer?**

*We serve many companies from one organization. Could someone show me the whole flow in Python?*

Create a user profile for the customer, then pass its ID as `user_profile_id` on the message request:

```python
profile = client.user_profiles.create(
    name="Example Corp",
    access_type="passthrough",
    external_user_details={"reference_id": "cust-123"},
)
message = client.messages.create(
    model="claude-opus-5-6",
    max_tokens=16000,
    messages=[{"role": "user", "content": "Hello"}],
    user_profile_id=profile.id,
)
```

A user profile is the record for one end customer; a company gets a single profile, however many people work there. The example uses `"passthrough"`, which is for customers buying API access from you. In production, run the create step once per customer, since it isn't idempotent, and reuse the stored ID on every request. A request sent without a profile isn't attributed to any customer.